Filling out a web form or clicking through a site can be handed to Claude without leaving the Claude Desktop window. If the work in Chat, Claude Cowork, or Claude Code involves a website, Claude can open Chrome and type, click, and complete forms as a person would. What makes this possible is the Claude in Chrome extension, offered on paid plans and connected through Settings in the desktop app. Letting Claude interact with sites directly is still risky despite Anthropic's safety classifiers.